**A redirect into your internal network**

One redirect, or one link that Claude clicks, is enough to land the browser on `127.0.0.1` or `localhost`, on a private network range, or on a link-local address like `169.254.169.254`, which serves cloud metadata. Having a URL policy on the beta SDK browser toolset (Python or TypeScript) doesn't prevent this, as the policy sees only `navigate` URLs. The control for private and link-local destinations is egress rules on the container. Loopback is the exception: no rule enforced from outside the container stops it.